Oracle AI Data Platform Workbench Databricks Migrator, Oracle's plugin for moving work from Databricks to Oracle AI Data Platform (AIDP), divides a migration into two passes. Pass 1 is a dependency rewrite. Pass 2 goes cell by cell, executing, verifying and fixing each cell on a live AIDP cluster with Claude, as Oracle's listing in the Claude plugin marketplace describes it.